**Why MCP moved routing data into HTTP headers**

The Model Context Protocol (MCP) carries its messages as JSON-RPC, and over HTTP those messages travel in the body of a POST request. SEP-2243, titled "HTTP Header Standardization for Streamable HTTP Transport", addressed a side effect of that arrangement. The MCP Transports Working Group created the Standards Track proposal on 2026-02-04, and it has reached Final status. It now serves as a historical record of the design as accepted. Later protocol changes do not appear in it, so the current MCP specification and its changelog are the authoritative statement of requirements.

The problem was that everything a network component needed for routing sat inside the JSON-RPC payload. Four kinds of infrastructure were affected:

- A load balancer had to terminate TLS and parse the entire JSON body before it could read routing information such as a region or a tool name.
- Proxies and gateways could not make routing decisions without deep packet inspection, meaning examination of the message contents.
- Observability tools had only limited visibility into MCP traffic patterns.
- Rate limiters and web application firewalls (WAFs) could not apply policies based on MCP-specific fields.

The remedy in SEP-2243 is mirroring: key fields from the JSON-RPC payload are copied into standard HTTP headers on the Streamable HTTP transport. The simplest case is the `Mcp-Method` header, which repeats the body's `method` field and is required on every POST, whether the message is a request or a notification. With such values in the headers, load balancers, proxies and observability tools can route and process MCP traffic without inspecting the body, which lowers latency and computational overhead.